**Tying a log line to a single request**

Omar runs the backend for a language tutoring app. When a learner reports an odd reply, he matches timestamps by hand to work out which call produced it. Some calls return ordinary objects and others stream.

The Anthropic TypeScript SDK exposes a request ID for both cases under slightly different names. Version 0.33.0 (2024-12-17) added the `._request_id` property, with a leading underscore, to object responses. Version 0.35.0 (2025-01-21) added a `.request_id` getter on streams, along with `.withResponse()` on streams and beta message streaming helpers. Version 0.36.0 (2025-01-23) then exposed a `response` property on streams as well.

Omar can log `._request_id` for object responses and `.request_id` for streams. He needs 0.35.0 or later to have both, and 0.36.0 or later for the stream's `response` property.